`mcp-tunnel` is the name that Helm commands assume, along with `values.yaml`, in the Claude Enterprise steps for correcting an MCP tunnel's domain or ID. An install with another install name substitutes that name in every step and command, including those on linked pages. Docker Compose commands run in the install's deployment directory. Argo CD and `kubectl apply` installs, Kustomize included, use the Helm instructions wherever their tool has none of its own. A step that says otherwise overrides these defaults.